**Claude didn't do what I expected, and I have no idea where to begin fixing it. What do experienced users try first?**

Tell Claude. When troubleshooting with an AI, the best first step is to describe the problem you are having and ask it to help you solve it. Suppose an instruction from one chat wasn't followed in a new one. You could write:

```
In a different chat, I asked you to answer all my questions in the form of a table, but you did not do that here. What would I have to do for you to answer all my questions as tables in the future? Give me a step-by-step guide.
```

Claude will probably direct you to add a standing instruction in Settings.